An inventory agent that Kwame wrote on the Claude API often asks for several warehouse lookups in a single reply. His loop waits for the whole reply, collects the tool calls, and only then runs the first one. No person watches this job, so he never considered changing how replies are delivered.

Streaming, in which the API delivers the reply as a series of events while it's generated, can save real time in this loop. The tool calls in a reply arrive one after another, and each finishes streaming before the reply does. Kwame's loop can therefore start each tool as soon as its call has arrived, while the rest of the reply is still coming in. Starting tools early is recommended when replies carry several tool calls. In the Python SDK he would switch from `create()` to `client.messages.stream()`.